**Our ticketing server has one tool I don't want Claude touching. If I leave it out of the connector's tool list, that blocks it, right?**

No, leaving it out does not block it. Under **Tool policy** in a Claude for Government connector, each of the MCP server's tools can be switched on, switched off, or left unlisted. An unlisted tool has no rule from your organization at all.

To block a tool, list it and switch it off. On Claude Desktop, a switched-off tool is blocked, so Claude cannot use it. If tool discovery didn't find the tool, add it by name. Keep in mind that the Claude for Microsoft 365 add-in cannot receive a connector that has any tool switched off.